Code that already calls `claude-opus-4-5-20251101`, `claude-opus-4-6`, `claude-opus-4-7` or `claude-opus-4-8` on Claude Platform does not need a different model to get JSON that follows a schema. The same is true of code that calls `claude-opus-5`, `claude-opus-5-5` or `claude-opus-5-6`. All seven Claude Opus models can take a JSON schema with the request and return a response that matches it, because they support the feature named structured outputs.